`/ultrareview`, the slash command typed inside a Claude Code session, was changed in version 2.1.314 on October 30, 2026. It began checking workspace trust before it ran git. The command-line form, `claude ultrareview`, already worked in that order, so the release brought the slash command in line with it.

```
/ultrareview
claude ultrareview
```